**New to Playwright. What's a "request hook", and what goes in it for a Claude browser driver?**

It's the function your automation library calls before each request. In a driver for the beta browser toolset (Python or TypeScript SDK), have it call the same check as your URL policy, so the rules are written once. Here `is_allowed` is your function that returns `True` for permitted URLs:

```python
class MyBrowser(BetaAbstractBrowserToolset20260801):
    ...

    # Register with context.route("**/*", self._guard)
    def _guard(self, route):
        if not is_allowed(route.request.url):
            return route.abort("blockedbyclient")
        route.continue_()
```

In TypeScript, read the URL with `route.request().url()` and let a request through with `route.continue()`. The `route.abort("blockedbyclient")` call is the same. This hook doesn't see WebSocket handshakes, service-worker requests or redirect hops.